**Q: I assume Legal Data Hunter pads its 23M+ documents with text scraped off websites?**

Legal Data Hunter says it does not. Its listing in the Claude marketplace ends its description with the statement "Authoritative primary sources only, no scraped web copy." In other words, the company claims that the database contains original legal documents from authoritative origins and excludes copies scraped from the web. This fits with how it describes its intake: it says it ingests directly from official registries such as Légifrance, EUR-Lex and the European Court of Human Rights. The statement is Legal Data Hunter's own description of its practice.